Copying an example from the hosted Skills guide for Managed Agents, a developer at a property-management company tries to give a lease-drafting agent one of the ready-made skills. Her agent runs on a self-hosted Claude Managed Agents server, where the example can't be used as written.

The prebuilt skills that the hosted examples rely on aren't available on a self-hosted Claude Managed Agents server. The route that works is to write a custom skill and upload it. Layout matters: all of a skill's files belong in one top-level folder, with the `SKILL.md` file inside that folder, following the pattern `my-skill/SKILL.md`. For her lease instructions, that looks like this:

```text
lease-drafting/SKILL.md
```

Any other files that belong to this skill go under the same `lease-drafting` folder, and a second skill gets a top-level folder of its own.